To find out programmatically what a Claude model supports, an application can ask the Claude API and read three fields from the response: a `capabilities` object, `max_input_tokens`, and `max_tokens`. They are returned by `GET /v1/models` and by `GET /v1/models/{model_id}`, which takes a model's ID in the path. These endpoints belong to the Models API, which gained the capability fields on March 18, 2026.